**Q: I've handled legal process for years and want to compare my checklist with Anthropic's. What does its legal plugin expect a subpoena response template to contain?**

The legal-response skill, invoked as `/legal-response subpoena` in the Legal Productivity Plugin of Anthropic's knowledge-work-plugins repository, lists five key elements for a subpoena or legal process template:

- Case reference and jurisdiction
- Specific objections, if any
- Preservation confirmation
- Timeline for compliance
- Privilege log reference, if applicable

Two of the five are conditional: objections appear only when there are some, and the privilege log reference only where it applies. The skill warns that subpoena responses almost always require individualized counsel review, so a template with all five elements is still a starting framework and not a final response.